**Requesting a book list in Java without the local schema check**

Suppose an application wants novel titles from Claude Opus 5.6 as JSON matching `static class BookList { public List<String> books; }`, and the Claude Java SDK's local schema validation is causing compatibility issues. The builder chain below sets the model, a 2048-token limit, the schema class with validation disabled, and the prompt:

```java
StructuredMessageCreateParams<BookList> createParams = MessageCreateParams.builder()
    .model(Model.CLAUDE_OPUS_5_6)
    .maxTokens(2048)
    .outputConfig(BookList.class, JsonSchemaLocalValidation.NO)
    .addUserMessage("List some famous late twentieth century novels.")
    .build();
```

The built structured outputs request has the type `StructuredMessageCreateParams<BookList>`.